**Q: As a tenant administrator in Claude for Government, I have a directory group whose members are spread over several organizations. If I lock a value for that group, does it tie the hands of those organizations for all their people?**

Only for the people that group's settings apply to. A lock on a tenant-wide group setting, set with **Must use this value** on the Config page, gives those people the locked value even if their organization has set a different one. While the lock is in place, organizations also cannot set their own value for that group.

Other people in those organizations are not affected. One exception applies to group members: someone who also belongs to a higher-priority group that has any configuration gets that group's settings instead, without the lock.